Consensus Estimates is the part of the S&P Global tear-sheet skill's Equity Research Tear Sheet that shows what the Street expects for a fiscal year and the following year:

```
| Metric | FY[year] Est. | FY[year+1] Est. |
|---|---|---|
| Revenue | | |
| EPS (normalized) | | |
| EBITDA | | |
```

The skill calls for normalized/adjusted EPS (earnings per share) where available, on the grounds that GAAP EPS can be distorted by one-time items and is less useful for forward estimates.